Over a weekend, an independent developer named Rashid came up with an idea for a new Model Context Protocol (MCP) group on developer tooling. He wrote a polished description of its mission and members and intends to open a pull request on Monday, hoping that the write-up will be what gets the group started.

He has the order reversed. The write-up is a charter, the document recording a group's mission, scope, leadership, membership and operations, and it can be submitted only once the group is already sponsored under the MCP "Forming a group" process. The condition covers working groups and interest groups equally.

Rashid should begin with "Forming a group", which is the route for starting a group. After sponsorship, he copies the charter template into the charter file, runs `npm run prep`, pushes, and opens the pull request for a Core Maintainer to review.